Two requests land on the developer of a surf school's operations assistant. The owner wants it connected to an outside booking vendor's service, and the head instructor wants it to know the school's own method for matching boards to beginners.

In Claude Managed Agents (beta), these map to separate fields of the agent, the reusable configuration behind each session. The vendor connection belongs in `mcp_servers`, which lists MCP servers that provide standardized third-party capabilities, so it fits if the vendor offers an MCP server. The teaching method belongs in `skills`, which lists Skills that supply domain-specific context with progressive disclosure.

Both fields are optional and can be overridden for a single session without changing the agent. An agent created without them shows `"mcp_servers": []` and `"skills": []` in the documented response.